On Claude 5.5 and earlier models, `defer_loading`, the Claude API setting that keeps a tool out of the system-prompt prefix until tool search finds it, acts independently of grammar construction for strict mode. The strict mode grammar is built from the complete list of tools, deferred or not. As a result, grammar caching survives when tools load dynamically during a conversation.